How does an application tell that a Claude API response is asking for tools to be run? The signal is the value `tool_use` in the response's `stop_reason` field. That value does not reveal how many calls were made, so the application has to look through the content of the assistant turn. Several `tool_use` blocks, one per requested call, can sit together in that one turn, which is what parallel tool use produces.